**The tres-settings-management skill**

TRES Finance publishes an official plugin for Claude Code, `tres-finance-plugin`, which covers blockchain accounting workflows, ledger management and transaction analysis. It lives in the GitHub repository anthropics/claude-plugins-community and is built from a set of skills, each a file of instructions for one kind of task. One of them, tres-settings-management, lets users view and modify configuration through the TRES MCP GraphQL API.

Configuration in TRES Finance exists at two levels. Organization Settings govern the entire org: how cost basis is calculated, which features are enabled, how the ERP integration behaves, where prices come from and when commits are scheduled. Platform Settings are narrower. They apply to a single platform, meaning a blockchain or exchange such as Ethereum or Arbitrum, and can optionally apply to one wallet. Commit strategy, sync date boundaries, balance diff and asset filtering belong to this second level.

The skill's description states when it should be used: questions about org settings, platform settings, configuration, feature flags, enabling or disabling platforms, balance diff, commit strategy, cost basis, ERP, pricing, sync boundaries, or any operation that reads or writes a setting. Among its trigger phrases are "get settings", "update settings", "enable platform", "disable platform", "cost basis strategy" and "set min sync date".

Some requests name no particular setting. For a user who says only "show me the settings", the skill instructs Claude to offer ten categories, each with a plain-language explanation: Cost Basis, Commit Pipeline, Internal Transfers, Pricing, ERP Integration, Dashboard & Features, Staking, Reconciliation, Reports and Platform Collection.